Priya builds booking software for a chain of dental clinics and wants her program to send appointment notes to Claude and get a summary back. She has chatted with Claude in a browser before and assumes her script can connect the same way, but she has no credential to put in her code.

A request to the Anthropic API needs a secret API key, a private credential that goes with her requests. The place to create one is the Claude Console. Priya signs in to the Console, or makes an account if she doesn't have one, opens the API keys page, and clicks Create key. She also opens the Billing page, because requests fail when there is no credit. The full key appears only once, so she copies it immediately.